Credential resolution in an SDK client for Claude in Amazon Bedrock (`bedrock-mantle`) has three levels, from highest priority to lowest:

1. Credentials passed when the client is created.
2. The `AWS_BEARER_TOKEN_BEDROCK` environment variable, which holds a bearer token (an Amazon Bedrock API key).
3. The client's AWS credential chain, which includes `AWS_ACCESS_KEY_ID`, `AWS_SECRET_ACCESS_KEY` and `AWS_SESSION_TOKEN`.

When the environment contains both a bearer token and AWS keys, and nothing was passed to the client, the bearer token is the one used.